Raj tracks model spending for a customer-support team and wants to know how many tokens go into condensing long conversations. He found the step in his traces of Claude API traffic, but his dashboard query for its token counts looks in the wrong place.

In OpenTelemetry traces from the Claude API, the `anthropic.compaction` span marks the step in which the API compacts the context of a Messages API request or a Managed Agents turn. The numbers he needs are one level lower. The span has one `anthropic.model_request` child for each model request that the compaction makes, and the compaction's model and token usage are recorded on those children.

Raj's query should select the `anthropic.model_request` spans whose parent is an `anthropic.compaction` span, then add up their token usage. The same children tell him which model did the work.